**Q: What can Claude do with Jira and Confluence?**

Once it has access to Atlassian's Jira and Confluence through Integrations, Anthropic's feature for connecting apps and tools to Claude, Claude can collaborate with you on building new products and on managing tasks more effectively. Anthropic's May 1, 2025 announcement also says Claude can help scale your work by summarizing and creating multiple Confluence pages and Jira work items at once. Jira and Confluence were among the services available when Integrations launched on that date.